**Exercises: predict what the `ant` CLI does next**

Four situations involve `ant`, Claude Platform's CLI. The *active profile* is the stored sign-in used by any command that names no profile.

**1.** A shell has `ANTHROPIC_API_KEY` set, and an admin token has just been exported to `ANTHROPIC_AUTH_TOKEN`. Which credential does the next call use?

*The key.* The SDK and the CLI prefer it over the token for as long as the variable is set. After `unset ANTHROPIC_API_KEY`, they send the exported token on each call from that shell, and the active profile makes no difference.

**2.** Mei runs these commands on a fresh install. Under which profile is the second sign-in stored?

```bash
ant auth login --profile research
ant auth login
```

*`research`.* The first command created that profile and activated it, displacing `default`. The second names no profile, so it uses the active one. Naming `research` through `ANTHROPIC_PROFILE` in the first sign-in would have activated it too.

**3.** In terminal A, Mei runs `ant auth login --profile admin --admin` and exports the token. Is terminal B affected?

*Partly.* Variables set or unset in A stay in A. The active profile is shared, though, so clients in B that rely on it can run as an admin until she switches back, for example with `ant profile activate default` if `default` was active before. For A's variables, she either closes A, or unsets `ANTHROPIC_AUTH_TOKEN` and restores `ANTHROPIC_API_KEY` if she uses it.

**4.** With `research` active, she runs `ant auth logout`. What survives?

*The profile's organization and workspace.* Only the stored credentials of `research` are removed. `ant auth logout --all` would have cleared every profile, including those settings.